Hoping to skip writing chunking logic, a developer at a used-car marketplace asks whether a tier upgrade would let all 180,000 vehicle descriptions go to Claude as one submission.

It wouldn't. In the Claude Message Batches API, a single Message Batch holds at most 100,000 batch requests, where a batch request is one part of the batch. That maximum is identical on the Start, Build, and Scale tiers.

Split the work into two batches, for example 100,000 and 80,000. What does grow with the tier is the processing queue limit on batch requests waiting at the same time: 200,000 on Start, 300,000 on Build, and 500,000 on Scale. With an otherwise empty queue, both batches fit together even on the Start tier.